**Worked example: tracing one request against the advisor's caps**

Consider a Claude API request with `claude-haiku-5-5` as the executor, the model that writes most of the output. It includes the beta advisor tool, which supplies planning guidance from another model during generation. The definition uses illustrative limits:

```json
{
  "type": "advisor_20260301",
  "name": "advisor",
  "model": "claude-opus-5-5",
  "max_uses": 2,
  "max_tokens": 1000
}
```

`max_uses` permits two consultations in this request. `max_tokens` permits 1,000 tokens per consultation, counting the advisor's thinking and text together. Suppose that the advisor is called three times.

**Call one finishes under the cap.** Because `max_tokens` is set, the server places a remaining-tokens budget block in the advisor's prompt. Its purpose is to let the advisor fit its output to the space available. In this run the advice ends within 1,000 tokens and reaches the executor whole.

**Call two hits the cap.** The budget block is present again, but the output reaches 1,000 tokens. The result block reports `stop_reason: "max_tokens"`. The executor receives the advice with a truncation note appended to it.

**Call three exceeds the count.** Two consultations have already been used, so the third goes over `max_uses`. The `advisor_tool_result` block holds an error object as its `content`:

```json
{"type": "advisor_tool_result_error", "error_code": "max_uses_exceeded"}
```

Application code can tell the last two outcomes apart by where the signal appears. Truncated advice shows in the result block's `stop_reason`, while an exhausted consultation count shows in the `error_code` of the block's `content`.